**Can CMEK registration on Claude Platform be scripted?**

Yes. Suppose you built your Azure Key Vault key with CLI commands and want the next stage in code too. On Claude Platform, adding a customer-managed encryption key (CMEK) and attaching it to a workspace can be done from a script instead of through the Claude Console. Attachment is permanent, so check the target workspace first. The interface for this is the Admin API.